**Need to alert our team only when a Claude request fails on an enforced spend limit. Rust. How do I single out that one error?**

Compare the API error's code. In the Claude API Rust SDK, the error inside `CallError::Api` has an `error_code()` method for detecting a specific failure, and the codes live in `anthropic::error::ErrorCode`:

```rust
use anthropic::CallError;

match client.messages().create(params).await {
    Ok(message) => println!("{}", message.text()),
    Err(CallError::Api(error))
        if error.error_code() == Some(&anthropic::error::ErrorCode::EnforcedSpendLimitReached) =>
    {
        eprintln!("Spend limit reached: {error}");
    }
    Err(error) => return Err(error.into()),
}
```

The method returns an `Option` holding a reference, which is why the comparison is written `Some(&...)`. Don't search the message text for words like "spend limit"; match on the variant, `kind()` or the code.